`claude plugin validate`, the Claude Code shell command that checks plugin and marketplace manifests, inspects a file's fields to classify it when the name isn't `plugin.json` or `marketplace.json` and the file sits outside a `.claude-plugin` directory. Three cases lead to marketplace validation: `plugins` is an array; `plugins` and `owner` both appear; or the file has a field that only `marketplace.json` defines, such as `owner`, and none that only `plugin.json` defines, such as `author`. A file matching none of these cases gets the plugin manifest checks.